Each call from a bookkeeping app sends a long supplier invoice to the Claude API and receives one short expense category. There is no follow-up turn, and raising effort on the old model left the eval score unchanged. The developer has heard that a stronger model at low effort is frequently cheapest and wonders whether that applies.

Her workload is input-heavy, single-shot and effort-flat, which puts it in the exception class of a model × effort cost search. In that class, per-token price dominates what a task costs.

She still runs the staircase walk, the search that steps down a model tier after passing the quality floor and moves to higher effort after failing it. The entry cell stays the highest cost-plausible new-generation tier at low effort. She should expect to step down the tiers quickly and should budget her repeat runs for the bottom rows.